**Limits on memory store metadata in the Claude API?**

There are three. A single store may carry no more than 16 key-value pairs in `metadata`. Each key has to be 1 to 64 characters long, and each value, which is a string, can run up to 512 characters.

`metadata` is an optional body parameter of the beta `POST /v1/memory_stores` endpoint (send `agent-memory-2026-07-22` or `managed-agents-2026-04-01` in `anthropic-beta`). The pairs are for your own bookkeeping, for example the end user who owns the store, and the agent doesn't see them.